**Mining stored reasoning for a debugging tool**

Hoping to learn why a crossword-hint generator sometimes gives away the answer, a developer plans a script that pulls Claude's reasoning out of the files accumulating in the company's cloud bucket. The workspace uses Enterprise Frontier Safeguards (EFS), which is in beta, and the files in question are Sealed Safety Data.

That script has nothing to parse. Sealed Safety Data does hold prompts, responses, and model reasoning, but it's encrypted in Anthropic's format, and its purpose is automated safety monitoring. Owning the bucket doesn't make it readable to your team.

The category meant for human eyes is the Transcript, a readable copy of a prompt and response. To study the hints, the developer should look at Transcripts, which Anthropic sends to the bucket chosen under **Safety Case and Transcript storage** on the workspace's **Enterprise Frontier Safeguards** card.